A developer starting a new shopping assistant, merchant assistant, or commerce chatbot in Claude Code can have it built on Anthropic's reference packages in anthropics/commerce-agents. The process runs in three moves: questions about the developer's stack, a playback of the plan, and scaffolding for the shopping role, the merchant role, or the pair. The command that does this is `/scaffold-commerce-agent`, from the commerce-builder plugin. When the agent is already running rather than new, the plugin sends the work to `/review-commerce-agent`.